A podcast producer hosts listening parties on a fan site with embedded Zoom meetings. She wants to play clips from a browser tab so that guests hear them, and some hosts would like to hide their messy rooms behind a picture.

Which browser to recommend depends on the feature, according to the browser support reference in the Zoom plugin for Claude, a partner-built plugin in anthropics/knowledge-work-plugins. In the Zoom Meeting SDK for Web, virtual background works only on Chrome, Firefox and Edge; Safari, iOS/iPadOS and Android lack it. Sharing tab audio is narrower still. It works only on Chrome and Edge, and there it requires SharedArrayBuffer, which means the site must enable COOP/COEP headers.

Her instructions tell hosts to use desktop Chrome or Edge, the two browsers that cover both needs, once her developer has turned on those headers.